**What's `skills` for on an agent?**

In Claude Managed Agents, `skills` is an optional array you pass to `agents.create()` to give the agent customized best-practices context. That context is delivered with progressive disclosure. Suppose your team has its own conventions for reviewing code or writing migration scripts: guidance of that kind is what the field is meant to carry. It is separate from `system`, the prompt that defines the agent's behavior, and from `mcp_servers`, which connects third-party capabilities such as GitHub. One agent can list up to 500 skills, and a session created with the `agent_with_overrides` form can override `skills` for that session only.